The word "legacy" next to Claude Opus 5.5 worries the maintainer of a brewery's recipe-scaling assistant. He wants to move to something newer but fears redoing his cost model and the code that sizes long prompts.

Claude Opus 5.6 is the current Opus model and the one Anthropic suggests migrating to from Claude Opus 5.5. The figures his spreadsheet depends on are identical on both: $4 per million input tokens, $20 per million output tokens, a 1M-token context window and 128K tokens of maximum output.

One listed difference is the reliable knowledge cutoff, the date through which a model's knowledge is most extensive and reliable. It is October 2026 for Claude Opus 5.6 and June 2026 for Claude Opus 5.5. Before switching, he can read the Claude Opus 5.6 migration guide, which covers what changes when moving from Claude Opus 5.5.